**How to set thinking explicitly in a Messages API request (Python)**

Thinking lets Claude work through a problem before answering. These steps make an application's thinking setting deliberate.

**1. Check the model.** The default behavior, the values that the `thinking` field accepts, and the effect of each value all depend on which Claude model handles the request. A setting that suits one model needs checking again after a model change.

**2. Turn thinking on where needed.** The Messages API has thinking on by default. For a model whose default is off, the `thinking` field enables it. This Python SDK request sets the field explicitly on Claude Opus 5.6:

```python
import anthropic

client = anthropic.Anthropic()

response = client.messages.create(
    model="claude-opus-5-6",
    max_tokens=16000,
    thinking={"type": "adaptive"},
    messages=[{"role": "user", "content": "Plan a three-step data migration."}],
)

for block in response.content:
    if block.type == "text":
        print(block.text)
```

**3. Tune spending with effort.** Effort controls how many tokens Claude spends on a response. It lets one model serve both hard and routine work by trading depth against speed and cost. Raise it when answers come back shallow, and lower it when simple requests run slow or expensive.

**4. Disable thinking only where the model allows it.** Sending `thinking: {"type": "disabled"}` switches thinking off, but that works only on models that accept the value. A few models do. Lowering effort is the better first move, so try it before removing thinking entirely.